Suppose you set your own `user.id` for Claude Code's OpenTelemetry export and the datapoints and events still show Claude Code's value. That result is expected, because a built-in value wins in those places whenever a custom key collides with a standard attribute. A custom value does take over for `client.platform` and for the repository attributes. The rule governs keys supplied through the `OTEL_RESOURCE_ATTRIBUTES` environment variable.